In-app surveys in Claude Enterprise collect a team's own perspective on its work with Claude, and their default questions focus on value. As Anthropic described them in October 2026, the defaults ask about the most valuable thing someone has done with Claude recently, how Claude changed the time that work took, which use of Claude a teammate should copy, and what would break or slow down first if the team lost access tomorrow.